A developer printing the output of a `claude-opus-5-6` agent with adaptive thinking and tools may see a remark appear just ahead of a tool call, sometimes as a `"text"` block and sometimes as `"thinking"`. The Claude Messages API delivers these pre-call notes in either form. Text is the ordinary case, as in "Stock covers about 3 weeks. Next, I'll check the supplier." When the note shows up as thinking, it is a progress update.